Engineers are convinced more by seeing Claude Code succeed once on code they own than by sitting through a presentation about it. A colleague who already uses the tool can produce that result by working alongside the beginner for fifteen minutes, and one session per person is the whole offer. The Claude Code champion kit lists this practice as "Pair on a first task" and recommends extending it to everyone who is starting out.